**Q: So my study app asks Claude dozens of questions about one big textbook chapter, and the bill is climbing. Does the API have anything for that?**

Prompt caching is the Claude API feature for this case. It caches large context, such as a long system prompt or document, to reduce costs, with savings of up to 90%. That figure is an upper bound. In the Python SDK, the recommended way to turn it on is a top-level `cache_control` argument, which caches the last cacheable block in the request:

```python
response = client.messages.create(
    model="claude-opus-5-6",
    max_tokens=16000,
    cache_control={"type": "ephemeral"},
    system=chapter_text,
    messages=[{"role": "user", "content": "Quiz me on the main ideas"}]
)
```

`chapter_text` is the chapter as a string. Keep it byte-for-byte identical between calls, because caching is a prefix match: any change in the prefix invalidates everything after it.